**`callAgent` in the email-agent demo: args, return type, and can I pick the model?**

Yes, the model is selectable. In the email-agent demo (`anthropics/claude-agent-sdk-demos`), `callAgent` is a method of `ListenerContext`, the object passed to each TypeScript listener, and it spawns a Claude subagent. Its signature is:

```typescript
callAgent<T>(options: {
  prompt: string
  schema: JSONSchema
  model?: "opus" | "sonnet" | "haiku"
}): Promise<T>
```

The `prompt` string and the `schema` (a JSON Schema describing the structured answer) are required. The `model` field is optional and accepts `"opus"`, `"sonnet"` or `"haiku"`. The call returns `Promise<T>`, so you `await` it to get the structured result. The demo's Finance Email Labeler example marks its use of this method as applying "when callAgent is implemented".